Scores of 11, 6 and 11 out of 20 came from three fresh runs of one unchanged Claude model and effort configuration in a measured cost migration on a frontier-hard eval. Earlier, during selection, that configuration had drawn 11 of 20 and cleared the required minimum score by one point. Since nothing in the setup differed between runs, the five-point drop shows how little a one-point, one-repeat margin over the quality floor establishes.